`thinking` and `output_config` are the arguments that shape an adaptive thinking request in the Claude API Python SDK. In the call below to Claude Opus 5.6, `thinking` sets the adaptive type and opts in to summarized thinking text, and `output_config` sets the effort. The `effort` key accepts `low`, `medium`, `high`, `xhigh` or `max`.

```python
response = client.messages.create(
    model="claude-opus-5-6",
    max_tokens=16000,
    thinking={"type": "adaptive", "display": "summarized"},
    output_config={"effort": "high"},
    messages=[{"role": "user", "content": "What is 27 * 453?"}]
)
```